Under the **Archived** or **All** filter, the Claude Console's MCP tunnels list shows tunnels that have been archived, but a listing there says nothing about reuse. Archiving is permanent, and each of those tunnels stopped accepting connections when it was archived. They no longer offer a way in to the MCP servers on your private network. MCP tunnels on Claude Platform are in research preview, with access by request.